**Q: Big refactor, lots of files. How do I see everything Claude Code intends to change before it edits anything?**

Use plan mode, the Claude Code mode in which you review the full scope of a change before any edits are made. To turn it on, press **Shift+Tab** until the mode indicator shows "plan." Check the indicator, since it may take more than one press. Then describe the change:

```
> refactor the auth module to use the new session store instead of SessionCache
```

Claude Code responds with a plan, and no files are edited until you approve it. Plan mode is the right choice when a change spans multiple files, as your refactor does.